**Sending a passage and a question together to Claude Opus 5.6 from Go**

A user types a question, the application retrieves a matching passage, and both need to reach the Claude API with citations turned on. The Anthropic Go SDK handles this in a single user message. The passage becomes a `search_result` block, the question becomes a text block via `anthropic.NewTextBlock`, and the function that combines them is `anthropic.NewUserMessage`:

```go
response, err := client.Messages.New(context.Background(), anthropic.MessageNewParams{
    Model:     "claude-opus-5-6",
    MaxTokens: 16000,
    Messages: []anthropic.MessageParam{
        anthropic.NewUserMessage(
            anthropic.ContentBlockParamUnion{OfSearchResult: &anthropic.SearchResultBlockParam{
                Source:    "https://docs.example.com/backups",
                Title:     "Backups",
                Content:   []anthropic.TextBlockParam{{Text: "Backups run every night."}},
                Citations: anthropic.CitationsConfigParam{Enabled: anthropic.Bool(true)},
            }},
            anthropic.NewTextBlock("How often do backups run?"),
        ),
    },
})
```